**Update Plugin Marketplace (Claude API)**

Update Plugin Marketplace sets the default installation setting for one of the organization's own plugin marketplaces. An installation setting says which members a Plugin is for. Any Plugin in that marketplace that has no setting of its own takes the default as its organization-wide setting, and this also holds for Plugins added to the marketplace later.

```
POST /v1/organizations/plugin_marketplaces/{marketplace_id}
```